**Q: Code review question. A teammate's Python code loops over Claude's reply and tests `block.type` before printing. Isn't the reply just one piece of text?**

Your teammate has it right. In the Anthropic Python SDK, `client.messages.create` returns a message whose `content` attribute is a list of content blocks. A content block is one item of the reply, and it carries a `type`. The blocks whose type is `"text"` keep Claude's words in `block.text`, so the loop visits each block and the condition selects the text ones. The Claude API quickstart prints its answer with the same pattern:

```python
import anthropic

client = anthropic.Anthropic()

message = client.messages.create(
    model="claude-opus-5-6",
    max_tokens=1000,
    messages=[{"role": "user", "content": "Explain what a binary search does."}],
)

for block in message.content:
    if block.type == "text":
        print(block.text)
```

Approve the loop and the check as written.